Code that expects one call to claim a single work item and then process it will not find that call on the worker class for self-hosted Claude Managed Agents sandboxes. Claiming happens either in the always-on `.run()` loop or in the mid-level poller. Once an item has been claimed, `.handle_item()` can service it without polling. A method called `run_one()` is not part of `EnvironmentWorker`.